`Secret` in C# and Go, or `secret` elsewhere, must be present on a work item (the unit a worker claims to run a session) when that session has memory stores attached on a self-hosted Claude Managed Agents environment (beta). If the worker has memory support enabled and the value is absent, the work item fails. The worker does not fall back to running the session without memory. Code of your own that launches the worker has to forward the work item's secret to it.